**Our team is polyglot: C#, Rust, PHP and some Python. Is there a cheat sheet for reaching the Claude workspace admin endpoints in each SDK?**

The Anthropic SDKs put Admin API workspace management under the same organization-then-workspaces path, spelled to suit each language:

- Python: `client.organization.workspaces`
- C# and Go: `client.Organization.Workspaces`
- Java and Rust: `client.organization().workspaces()`
- PHP: `$client->organization->workspaces`

Java and Rust use method calls with parentheses, C# and Go capitalize both names, and PHP uses arrows. Whichever language you write in, these endpoints need Admin API credentials, such as a Console Admin API key or an `org:admin` access token. A key scoped to one workspace won't work.